**Q: I'm building a small terminal app with the Python Agent SDK and I only ever get finished messages. How do I see Claude's output while it's still being written?**

Set `include_partial_messages=True` in `ClaudeAgentOptions`. In the Python Agent SDK (`claude-agent-sdk`), partial message updates during streaming arrive as `StreamEvent` messages, and you receive them only when that option is on. Without it, no `StreamEvent` reaches your loop. Import the class from `claude_agent_sdk.types`:

```python
import asyncio
from claude_agent_sdk import query, ClaudeAgentOptions
from claude_agent_sdk.types import StreamEvent


async def main():
    options = ClaudeAgentOptions(include_partial_messages=True)
    async for message in query(prompt="Create a Python web server", options=options):
        if isinstance(message, StreamEvent):
            print(message.event)


asyncio.run(main())
```

The `event` field printed here holds the raw Claude API stream event.